**My manager asked why last night's Claude Managed Agents run took the approach it did, and how much it consumed. Where do I look?**

Open the session viewer in the Claude Console. It lets you review what the agent did in a session, which is the evidence to go through for the first question. For the second, look at the per-session usage totals, which show what the agent used in that session.

The two are meant to be read together: the viewer covers the agent's activity and the totals cover its usage. Because the totals are kept per session, the figures for last night's run are those of its own session.